The tax-season-organizer skill, included in Anthropic's small-business plugin, sets a tax advice boundary in one line: "The skill surfaces options; the accountant advises." Its bad pattern is telling the user, "You should use a SEP-IRA to reduce your tax bill." Its good pattern has Claude note that the accountant may recommend a SEP-IRA or Solo 401(k) contribution to reduce taxable income, and that such contributions can significantly change the estimate.